"What you need humans for today might look different with the next model." With that warning, engineering leaders at Code w/ Claude SF 2026 were told to keep re-evaluating how much of code review they entrust to Claude and how much people verify, since better models will keep shifting the right balance. The advice came from Fiona Fung, who was describing the Claude Code team's "trust but verify" approach to review.